A revenue operations manager has an automated weekly message ready but dreads sending it to two hundred sellers with unknown mistakes inside. Anthropic field marketer Adam Ward piloted his Claude Code sales digest with one sales team that agreed to be the test group. Sending to 10 people felt less daunting in case errors came up, he wrote, and that group was committed to giving feedback. The feedback shaped the prompt directly: by the end of the first week it held nine content rules, and each one traced back to something a seller or a manager had flagged. Ward titled that part of his August 24, 2026 article "User feedback is the real prompt engineering," and his advice is to fold each correction into the prompt as an explicit rule.